A Claude Tag credential request can be refused because a block entry in one of your organization's bundles covers a host it lists. Before you edit that entry, check the reason the host was blocked. You can also drop the host from the credential and send the request again. The API can't change every entry, so for some of them the only place to make the change is claude.ai. In the beta Claude Tag API, available on Claude Enterprise plans for managing bundles attached to Slack channels, this conflict is reported as `credential_host_restricted`.